A Messages request in the Anthropic Java SDK can't go without `model` or `maxTokens`; dropping either one raises an exception in `create()` as well as in `createStreaming()`. The streaming method has a third such parameter, since it also throws when `messages` is absent. These cases mark the limits of `JsonMissing.of()`, the value passed to a builder method to forcibly skip a required Claude API parameter.